Technical capability alone could not get legal teams to adopt AI when certain guarantees were missing. Those teams needed absolute clarity on how data was handled, controls over jurisdiction, and a way to give their own clients detailed security documentation. Data privacy concerns of this kind were especially pronounced in the European Union. This account of the adoption barrier comes from Anthropic's customer case study on Wordsmith, the legal technology company that built its drafting engine on Claude.